The Version Drift guide in the Electron Meeting SDK skill of the partner-built Zoom plugin gives this as the third step of its control strategy: "Rebuild and smoke test on every runtime change." A smoke test is a quick check that basic functions still work. The advice applies to Zoom Meeting SDK integrations built on Electron, which the guide describes as sensitive to dependency drift, with Electron runtime upgrades among the causes it names.